**Q: I set `ANTHROPIC_MODEL` in my shell profile, and I assumed that's also how I choose the model in Claude Desktop's Code tab. Is it?**

That variable is for terminal sessions of Claude Code. The same goes for the `--model` launch flag, as in `claude --model claude-sonnet-5-5`: both of these apply when you run Claude Code from a terminal. The method that covers both places is the `/model` command, which works in Claude Desktop as well as in the terminal. So in the Desktop app, open the "Code" tab, type `/model`, and choose a model from the menu. Keep the flag and the environment variable for your command-line work.